**Briefing: Deepgram's reported results after rebuilding on Claude**

Deepgram is a North American startup that builds speech models: real-time speech-to-text, text-to-speech, and a Voice Agent API with Claude built in. It also rebuilt its own engineering on Claude in an effort it calls DG2. The figures below come from Anthropic's customer case study of Deepgram.

**Restaurant and drive-thru team.** This is Deepgram's most productive group, and roughly 95% of the code it ran was written by Claude. The case study also reports that one new hire shipped 40+ substantial pull requests in six weeks.

**New hires across the company.** Onboarding was measured in hours and days, not weeks.

**Research team.** Deepgram's researchers replaced roughly 80% of their legacy stack with an agent-native environment. Porting models to new hardware became routine work.

**Shared foundation.** The case study describes these workflows as running on the same skills and MCP infrastructure. At Deepgram, a skill is a reusable solution written up as a `SKILL.md` file in the shared `deepgram/agents` repository, where the whole company can use and improve it. MCP stands for the Model Context Protocol, over which Claude Code connects to systems that Deepgram's engineers already use, including Slack, Asana, GitHub and Grafana. According to the case study, this common base expanded Deepgram's capacity to build and support its voice AI products across engineering, research, and customer support.